**Am I right that the Zoom Meeting SDK hands back the current video order as a list of user IDs rather than as user objects?**

Yes. `GetVideoOrderList()` on `IMeetingVideoController`, the meeting's video controller, returns an `IList<unsigned int>*`, and each element is a user ID in the current order. The Zoom plugin's Windows Meeting SDK example tests the pointer for null before using it, then loops over the list, taking the length from `GetCount()` and each ID from `GetItem(i)`:

```cpp
IList<unsigned int>* orderList = videoCtrl->GetVideoOrderList();
if (orderList) {
    for (int i = 0; i < orderList->GetCount(); i++) {
        unsigned int userId = orderList->GetItem(i);
        // Process ordered user IDs
    }
}
```